**Beginner question: after reconnecting, can I just replay the event history and run every tool call in it?**

No, because the history also lists calls that were already answered. You do need it, though. In Claude Managed Agents with async tools, a call can wait on you while the session is `running`, so the latest idle might not list it. Read the history (`client.beta.sessions.events.list(session.id)` in Python) and keep a set of seen event IDs so that nothing starts twice.

A process restart empties that set, so check your own record before starting any call. For a call you recorded, send its result when you have it. If the work was lost, send an error result saying that the outcome is unknown.